The tokenizer that arrived with Claude Opus 4.7 is the current one for Claude models, and it fits fewer words into each million tokens than its predecessor did. Under it, 1M tokens corresponds to roughly 555k words, or about 2.5M Unicode characters. Models from before this tokenizer hold about 750k words in the same 1M tokens. As a smaller reference point, 200k tokens is roughly 150k words.